**Q: Launch day for Claude Cowork is coming up and it's my first rollout. What goes out that day?**

Three things happen on Claude Cowork launch day:

- **Onboarding guide.** Send it with install instructions. If IT has already pushed the Claude Desktop app through your MDM (device management) tool, confirm that to users instead.
- **Where to get help.** Announce the support channel and the office hours schedule. Office hours are drop-in sessions where users bring real work and get hands-on help.
- **People on the ground.** Have champions, the early adopters chosen in each department, available in their departments to help with first-time setup and answer questions.

As with every launch message, reinforce that users delegate a task to Claude Cowork and come back to a finished deliverable.